A tool call that would normally trigger a permission prompt is refused in two kinds of run: a bare Claude Code `-p` invocation, and a TypeScript Agent SDK `query()` with no `canUseTool` callback and no `permissionPromptToolName`. The exception is a call that a `PermissionRequest` hook allows. These refusals, and the ones Claude Code reaches by itself, appear in the stream as `SDKPermissionDeniedMessage`, which leaves out `PreToolUse` hook-path denials. Claude Code versions earlier than v2.1.223 sent no such event when a run had no callback.